**Q: If a conversation starts on Claude Opus 5.6 and I fail over to Claude Opus 5.5 halfway through, does the earlier reasoning come along?**

It doesn't. Thinking blocks produced by Claude Opus 5.6 don't carry to earlier models, and the same holds for Claude Sonnet 5.6.

Two related limits matter for a failover design. First, those thinking blocks work only in the account that produced them or in an account linked to it, so moving a conversation to an unrelated account won't preserve them. Second, the history-editing check, which concerns edits to earlier turns of a conversation, is enforced for every account on Claude Opus 5.6 and Claude Sonnet 5.6. No account is exempt, so avoid altering past turns when you resend the conversation.